List Connector Request Blocks, a beta Claude API endpoint available only to Claude Enterprise organizations, can be called with curl. The request sends the API version header, the required beta header and a bearer token read from `$ANTHROPIC_API_KEY`:

```bash
curl https://api.anthropic.com/v1/organizations/connector_request_blocks \
    -H 'anthropic-version: 2026-10-21' \
    -H 'anthropic-beta: ce-connectors-2026-09-16' \
    -H "Authorization: Bearer $ANTHROPIC_API_KEY"
```

The result is the organization's blocks, most recently set first.